**Combining exclusions with selected roles**

*We'd like to inspect three selected roles with Inference hooks while keeping our existing exclusion list as a backstop. Can both apply? And what's the way back to full coverage?*

They can't be combined. A Claude Enterprise organization scopes Inference hooks, the checks made by its AI security server, with either excluded roles or selected roles. Clear every excluded role first, and then switch **Inspect** to **Only selected roles**. Once switched, you add or remove roles in the selector under **Inspect**.

For full coverage again, turn **Limit by role** off. You are asked to confirm, and then every excluded role is removed and **Only selected roles** is turned off, so everyone is inspected. Note your exclusion list beforehand if you expect to rebuild it.